# Questions Reviewers Ask About an `anthropic` Python SDK 1.x Upgrade

A change that takes a project from 0.x to 1.x of the `anthropic` Python SDK introduces a few lines that can look suspicious or unexplained. These answers fit a pull request description.

**Our scanner flagged `httpx2`. Is it a typosquat of `httpx`?**

No. A typosquat is a package named to resemble a popular one, and unfamiliar names often trigger that alert. `httpx2` is the HTTP library that SDK 1.x itself depends on. It was forked from `httpx` by the original author, it is maintained, Pydantic publishes it (`github.com/pydantic/httpx2`), and its versions are numbered 2.x. A single line stating this provenance belongs in any change that introduces the package.

**Why does the entry point now open with this call?**

```python
import httpx2

httpx2.alias_httpx()
```

It is the alternative to rewriting `httpx` imports one module at a time, and it goes at the top of an application entry point. It also covers tools that patch `httpx`: `respx`, `pytest-httpx` and `vcrpy` for mocking and recording, OpenTelemetry and Sentry for instrumentation.

**Where did `compaction_control` go?**

Calls that use it break on 1.x. The upgrade moves them to server-side compaction.

**What should the description say about things that were not tested?**

It should list whatever could not be verified, such as a PyPI check skipped while offline, a missing type checker, tests that could not be run, or pre-commit hooks that need the new packages installed. It should also give the exact install or lock command that finishes the job.